**Q: I'm a developer on our Claude Platform org. Can I switch on Enterprise Frontier Safeguards myself?**

Only if you hold the Organization Admin role in the Claude Console. Setting up Enterprise Frontier Safeguards (EFS), which is in beta, requires that role. The first part of setup is getting access, and an Organization Admin does that by accepting the EFS terms on behalf of the organization. Check with your admin before anyone goes looking for the terms, though: when your Anthropic account team has already given the organization access, the acceptance step can be skipped. Access alone doesn't turn EFS on for any workspace, so that remains a separate step.